Usage credits that a person has purchased for a paid Claude plan are not refunded when the Pro, Max, or Ultra subscription is cancelled. The credit balance remains on the account after cancellation. There is a restriction on that balance, though: usage credits can only be used while a paid plan is active, so they can't be spent once the cancelled plan has ended and no paid plan is in place.